**Q: I'm writing a Claude Code mod. How do I notice when the prompt text changes without the user typing? Also, I thought `agent.spawn` could only block workflow agents. Is that still true?**

For the first part, use the `prompt.change` mod hook, added in Claude Code 2.1.300 on October 14, 2026. It is raised when the prompt box's text changes without a typed edit: a recalled history entry, a clear, an undo, or a plugin's fill.

Your second point is out of date. Before 2.1.300, the `agent.spawn` mod hook could only refuse workflow agents. That release added support for rewriting a workflow agent's `prompt` and `model` in the hook, so a mod can alter the agent instead of just rejecting it.